A greenhouse-automation company writes a setup script for new hires' laptops. Its coding environment supports Agent Skills, and the lead developer wants one terminal line that gives Claude current reference material for building the company's crop-advice assistant. Until now, each engineer copied documentation snippets into a shared folder.

The `claude-api` skill does that job. It is open source, it covers the Messages API and Claude Managed Agents (beta), and its source lives in the Anthropic skills repository at github.com/anthropics/skills. The `npx` command installs it from there:

```bash
npx skills add https://github.com/anthropics/skills --skill claude-api
```

The URL points at the repository, and `--skill claude-api` names the skill to add. This route works in any environment that supports Agent Skills. Engineers who work in Claude Code already have the skill, because it is bundled there and requires no installation.